**Questions and answers: what shapes an email made with Migma?**

Migma is a Claude marketplace plugin that designs and sends marketing email. Several inputs go into its work.

**Does it use emails a company has already sent?**
It can. Someone on Klaviyo, Mailchimp or HubSpot connects that platform and carries over recent emails and the audience. Migma learns from the messages that already work and makes new ones in the same style, aimed at the same people. HTML emails that come from anywhere else can be brought in as well.

**What design rules does it follow?**
Migma's marketplace listing says each email is built on six research-backed principles. They are personalization, tone, visuals, emotion, values and clarity.

**What stands behind its email engine?**
By Migma's account, the engine draws on insights from more than 100,000 emails. Migma also says it renders in modern and legacy inboxes alike, from Gmail to Outlook 2003.

**How is the audience picked?**
The user skips filters and describes who should get the email. Migma responds with AI-suggested segments, which are groups within the audience. The listing claims that relevant emails retain subscribers, raise engagement and help each campaign convert.

**Do results feed back into later emails?**
Yes. Once a campaign has gone out, the user can ask for four measures: delivery, opens, clicks and bounces. Claude converts the strongest signals into the brief for the email that follows.